# Audit: which MCP servers still reach Claude Code with `disableSideloadFlags` on

An administrator has set the managed key `disableSideloadFlags` to `true` (Claude Code v2.1.193 or later), which rejects `--mcp-config` and three other flags at startup. This audit lists the routes by which an MCP server can arrive and what happens to each.

1. **`--mcp-config` with only in-process `type: "sdk"` servers.** Claude Code accepts it, and this is why the VS Code extension continues to work.
2. **`--mcp-config` from an app such as Xcode.** The app can start Claude Code once its MCP server is listed in the managed setting `allowedMcpConfigFlagServers`.
3. **`claude mcp add` or a `.mcp.json` file.** Both remain open to users. Per-server control requires `allowedMcpServers`, the allowlist of servers that users can add.
4. **Server-delivered `--mcp-config` in a cloud session.** The session starts, and Claude Code ignores the entries.
5. **Server-delivered updates during a cloud session.** These are ignored as well, which affects cloud session configuration and SDK `setMcpServers()` calls that reach the session. For routes 4 and 5, the exempt entries include in-process `type: "sdk"` entries, the Slack tools of a Claude Tag session (v2.1.268 or later), and a self-hosted runner's repository tools (v2.1.301 or later).
6. **Plugins in the device's `org-plugins` directory, in Claude Desktop on 3P.** With the key deployed to the device, their MCP servers stay available in Code sessions and Cowork sessions on the user's machine, since the desktop app connects to them itself.